**Trimming the browser toolset for a read-only agent**

*Our agent only reads pages and never clicks. If we switch off parts of Claude's browser toolset, does the request get smaller, and how would we confirm it?*

It does get smaller. The `browser_toolset_20260801` entry bundles member tools, and disabling any of them through `configs` lowers the definition overhead, which is about 6,600 input tokens with the defaults:

```json
{
  "type": "browser_toolset_20260801",
  "configs": {"left_click": {"enabled": false}}
}
```

The count also moves the other way: enabling all four optional members adds about 880 tokens. At least one member has to stay enabled, or the API rejects the request.

To check your configuration, run it through the token counting endpoint for an estimate before sending, then read `usage` on the response for the exact figure.